**Listing every subdomain an MCP App links to**

Trusting `https://example.com` does not make `https://docs.example.com` skip Claude's link confirmation modal, because matching requires the exact hostname and never extends to subdomains. Letter case in the hostname makes no difference, and neither does the port. Only `https://` URLs qualify. These rules govern the HTTPS origin entry, one of two shapes that a directory connector can place in **Allowed link URIs** for its MCP App's `ui/open-link` requests.